# Worked example: finding tag values that start with "eng"

An administrator at a Claude Enterprise organization eligible for the beta Admin API for project tags has a tag key whose list names internal teams. She wants the entries beginning with "eng", using the List Project Tag Values endpoint of the Claude Admin API.

The unfiltered call is her starting point:

```bash
curl https://api.anthropic.com/v1/organizations/apps/project_tag_keys/$PROJECT_TAG_KEY_ID/values \
    -H 'anthropic-version: 2026-10-21' \
    -H 'anthropic-beta: ce-project-tags-2026-10-09' \
    -H "Authorization: Bearer $ANTHROPIC_API_KEY"
```

To narrow it she adds the `prefix` query parameter, which accepts 1 to 256 characters:

```bash
curl "https://api.anthropic.com/v1/organizations/apps/project_tag_keys/$PROJECT_TAG_KEY_ID/values?prefix=eng" \
    -H 'anthropic-version: 2026-10-21' \
    -H 'anthropic-beta: ce-project-tags-2026-10-09' \
    -H "Authorization: Bearer $ANTHROPIC_API_KEY"
```

Letter case is ignored in the match, so `Engineering`, `ENG-Platform` and `eng-tools` would all qualify with one request.

The team name is in each item's `value` field. In the endpoint's example response, an item in `data` also has `archived_at`, `created_at`, `project_tag_key_id` and a `type` of `"project_tag_value"`.

Suppose the response's `next_page` is a string and not `null`, meaning more matches remain. She copies it into `CURSOR` and sends it as `page`, which allows up to 48000 characters, repeating the same prefix:

```bash
curl -G https://api.anthropic.com/v1/organizations/apps/project_tag_keys/$PROJECT_TAG_KEY_ID/values \
    --data-urlencode "prefix=eng" \
    --data-urlencode "page=$CURSOR" \
    -H 'anthropic-version: 2026-10-21' \
    -H 'anthropic-beta: ce-project-tags-2026-10-09' \
    -H "Authorization: Bearer $ANTHROPIC_API_KEY"
```

Had she removed `prefix`, or added `include_archived=true` only on this second call, the API would have returned `400`.